The process-optimization skill in Anthropic's Operations plugin names five kinds of waste in its "Identify Waste" step. Waiting is time spent in queues or waiting for approvals. Rework covers steps that fail and need to be redone. Handoffs are listed because each one is a potential point of failure or delay. Over-processing means steps that add no value. Manual work refers to tasks that could be automated.